Checking every quote and fetching every URL in a cited research brief is the job of a stateless grader in one Claude Managed Agents tutorial from anthropics/claude-cookbooks. The grader works from a rubric, and the writer revises on its feedback until the brief passes. This loop uses Outcomes, which involves `user.define_outcome` and the `span.outcome_evaluation_*` events. Guidance on writing a rubric that a grader can act on is part of the same notebook, `CMA_verify_with_outcome_grader.ipynb`.